A blanket replacement of `.text` with `.text()` would damage a codebase during the `anthropic` Python SDK 1.x upgrade, since unrelated objects use that name, and `.parse()` too. The safe method is to trace origins: a value gets the new handling only when it leads back to a `.with_raw_response.` call, whether by way of a variable, a return value or a fixture. Type hints and import lines for those values change as well, from `anthropic._legacy_response.LegacyAPIResponse` to `anthropic.APIResponse` or `anthropic.AsyncAPIResponse`.